A security director oversees dozens of repositories. At present, an engineer opens each one in turn and starts a vulnerability scan by hand. The director wants something that keeps watch over the repositories as a service, and she has also been asked whether scans can run on Claude Mythos.

Both needs point to the Claude Security product, a managed service that monitors repositories and is available on the Enterprise plan. It is also the choice for running scans on Claude Mythos.

The name is easy to confuse with the Claude Security plugin for Claude Code. That plugin runs scans in a Claude Code session, from the shell with the `claude-security` command, or in GitHub Actions, and a session scan uses whichever models the user has access to in Claude Code. For managed monitoring or Claude Mythos, the director should look at the Enterprise product at https://claude.com/product/claude-security.